**Claude Academy**

Claude Academy, at academy.claude.com, offers guided courses about Claude. The courses are free, and they come with certificates of completion. Their subjects run from everyday Claude use to Cowork, which takes on goals on the desktop, Claude Code, the agentic coding tool for the terminal and IDE, and the Claude API.